**We moved self-hosted Claude Managed Agents from Compose to Kubernetes, and my backup script builds volume names from session IDs like it always did. Nothing matches. Why?**

The naming differs between the two platforms. On Kubernetes, a session's `/workspace` volume takes its name from the sandbox, not from the session ID:

```
workspace-<sandbox-name>
```

The `<project>-ws-<session-id>` form that your script builds belongs to Docker Compose. Change the script to work from the sandbox name. The copying rules stay the same: mount the volume read-only or copy from the running pod, use a tool such as `tar` that doesn't follow symbolic links, and confirm with `tar -tf` that the expected files are in the archive.